**`3xx` responses from an organization webhook endpoint**

A `3xx` status, meaning a redirect, causes Anthropic to disable the organization webhook endpoint that returned it (Claude API, beta). Two other conditions lead to the same result: the endpoint's URL resolving to a non-public IP address, and deliveries that keep failing. No notification follows. Anthropic also doesn't tell you when it drops an event or when it skips one because the endpoint is disabled.